# Incident write-up: a hypothetical dashboard that trusted its data (JavaScript)

This invented incident illustrates the safety defaults for hand-written pages in the `claude-api` skill's eval and hillclimb workflow.

**What happened.** A Node.js script built a dashboard in the flow directory, the folder that holds a flow's eval files. Three things broke:

1. One transcript contained `</script>`, which ended the embedded JSON block early.
2. A model's HTML answer, assigned through `innerHTML`, restyled the whole page.
3. A `ref` value of `../notes.txt` caused a file outside the flow directory to be inlined.

**Root cause.** The script treated disk content as trustworthy. Ids, tags, case text, transcripts, model output, `change.md` and diffs are all data, and the page must never interpret them as markup or instructions.

**Fixes.** All values now pass through one escape function, in text and in attributes, following the pattern in `build-report-lite.mjs`.

```js
const esc = (v) => String(v).replace(/[&<>"']/g, (c) => `&#${c.charCodeAt(0)};`);

const json = JSON.stringify(data).replace(/</g, "\\u003c");
const preview = `<iframe sandbox="" srcdoc="${esc(modelHtml)}"></iframe>`;
```

Embedded JSON writes `<` as `\u003c`, and the browser-side code displays it with `textContent`; `innerHTML` is gone. Model-written HTML is shown only inside an `<iframe>` whose `sandbox` attribute has no `allow-` flags, with the escaped markup in `srcdoc`.

Paths that come from data, such as an id or a `ref`, are now checked before use. The script reads, inlines or links one only when it is a regular file that resolves inside the flow directory. Symlinks, `..`, absolute paths and URLs are refused.